**Q: Why does claude-for-legal's demand letter skill care whether goods arrived in one delivery or several?**

The breach standard differs. According to the /demand-draft skill in Anthropic's litigation-legal plugin, perfect tender under U.C.C. § 2-601 applies cleanly to single-delivery goods contracts but does not transfer cleanly to installment contracts, where § 2-612 modifies the rule. The skill describes two tests under § 2-612. A buyer can reject a nonconforming installment only when the nonconformity substantially impairs the value of that installment and cannot be cured. A buyer can treat the whole contract as breached only when the nonconformity substantially impairs the value of the whole contract. For that reason the skill defaults to § 2-612 in multi-delivery goods disputes.